Checking that a new Claude API key works takes no SDK and no program, only a shell where the key is exported as `ANTHROPIC_API_KEY`. Send the key in the `x-api-key` header, add `content-type` and `anthropic-version`, and post a JSON body holding a model, a token limit and one user message to the Messages API.

```bash
curl https://api.anthropic.com/v1/messages \
  -H "content-type: application/json" \
  -H "x-api-key: $ANTHROPIC_API_KEY" \
  -H "anthropic-version: 2026-10-21" \
  -d '{
    "model": "claude-opus-5-6",
    "max_tokens": 1000,
    "messages": [{"role": "user", "content": "How do wind turbines work?"}]
  }'
```